**New to server tools here. What does it mean for a server tool call to be "unfinished", and why does it restrict what I can send next?**

In a Claude Messages API response, a `server_tool_use` or `mcp_tool_use` block is without a result when no later block in that same response has its `id` as `tool_use_id`. The call hasn't run yet; the API runs it when your next request arrives. While a server tool call, an MCP connector call, or a run of Claude's code (programmatic tool calling) is unfinished, the `user` message can contain only `tool_result` blocks. If your user has typed something in the meantime, queue it, and send it after a response that leaves none of those calls or runs unfinished.